New hires at a travel-booking company wait a day or two before someone remembers to let them into the company's Anthropic organization. The developer who maintains the onboarding bot wants that step to fire as soon as a hire's email address exists.

An invite through the Admin API handles this. The Admin API manages the organization itself, and the Python SDK offers it under `client.beta.organization` in releases from August 26, 2026 on. The call takes the person's address and a role:

```python
client.beta.organization.invites.create(email="user@example.com", role="developer")
```

The bot replaces the `email` value with the new hire's address and keeps `role="developer"` for engineers. Because invites are addressed by email, the bot needs no user ID for the person. For credentials, the default client reads `ANTHROPIC_API_KEY` automatically, and an Admin API key beginning with `sk-ant-admin` covers most Admin API endpoints.